On Monday a sales engineer read that a shaft job looked worth quoting. On Thursday, after the buyer confirmed the steel grade, he opens the inquiry again and needs to know whether Monday's advice still holds.

In the Claude for Manufacturing plugin, the customer-inquiry-intake skill reads incoming requests for quote and returns a bid or no-bid recommendation, marked provisional while questions are open. When a customer's answer flips that recommendation, the skill tells Claude to re-score and "say plainly that it changed and why." A provisional recommendation names in advance the answers that would move it, for example "if the material is 4140 rather than 4130 this becomes a no-bid."

If the buyer's reply said 4140, the engineer would see an explicit statement that the recommendation reversed and that the material caused it. The skill's reasoning is that a recommendation that silently reverses between two readings is worse than either version of it.